**Q: Which kinds of security findings does the anthropics/claude-ai-mcp policy want reported?**

The SECURITY.md file in the anthropics/claude-ai-mcp GitHub repository names three kinds among the issues that should be reported. The first is vulnerabilities in Claude.ai's MCP Connector. The second is authentication or authorization bypass in MCP integrations. The third is data exposure through MCP tools or resources. MCP stands for Model Context Protocol, and the repository covers its integration in Claude.ai. For any of these findings, the policy asks you to use Anthropic's responsible disclosure program at https://www.anthropic.com/responsible-disclosure rather than a public GitHub issue.